Three teams at Zapier took up Claude Cowork soon after its launch, and each used it in a very different way. To show how that work runs day to day, Anthropic interviewed one person from each team: Matt Brown (Senior Manager of Influencer Marketing), Larisa Cavallaro (AI Automation Engineer), and Joe Stych (Head of Product Marketing). Their answers were published as a customer Q&A about Zapier's marketing and engineering teams delegating work to Cowork, the product that lets Claude access local files and complete tasks autonomously.